**When a PDF parser mangles financial tables**

An engineer at an accounting software firm has been pulling text from financial statements with an ordinary PDF parser. Columns run together, and she keeps adding cleanup rules to match figures with their labels.

The Claude Cookbook recipe "Using Haiku as a sub-agent" takes another route. Financial statement PDFs such as Apple's are full of tables that are hard to parse with traditional PDF parsers, so the recipe converts each page to a base64-encoded PNG image and passes the images to Claude Haiku 5.5 (`claude-haiku-5-5`) through the Claude API. In Python, each page becomes an image block in the user message, where `base64_encoded_png` holds that page's encoded string:

```python
{
    "type": "image",
    "source": {
        "type": "base64",
        "media_type": "image/png",
        "data": base64_encoded_png,
    },
}
```

A text block with the extraction prompt follows the images.